Before writing any application code, a freelance developer named Olga wants to confirm from her terminal that her API key and store ID work, by saving one throwaway document.

A single curl command against the Claude API's Create a Memory endpoint is enough. It writes a memory, a text document at a path, into a memory store. She exports `MEMORY_STORE_ID` (a `memstore_...` value) and `ANTHROPIC_API_KEY`, then runs:

```bash
curl https://api.anthropic.com/v1/memory_stores/$MEMORY_STORE_ID/memories \
    -H 'Content-Type: application/json' \
    -H 'anthropic-version: 2026-10-21' \
    -H 'anthropic-beta: agent-memory-2026-07-22' \
    -H "Authorization: Bearer $ANTHROPIC_API_KEY" \
    -d '{
          "content": "content",
          "path": "/P"
        }'
```

The endpoint is in beta, and the command sends the header `anthropic-beta: agent-memory-2026-07-22` alongside `anthropic-version: 2026-10-21`. The key travels as a bearer token in `Authorization`. A 200 response returns the new memory object for path `/P`.